**Reduced supervision is unavailable in Claude Desktop chats**

An administrator of Claude Desktop on third-party (3P) may wonder whether a Chat conversation can run with less supervision. It can't: the default permission mode is the only one that Chat uses. Attempts to apply auto mode, or any other mode that reduces supervision, are rejected for these conversations. The rejection holds regardless of how `autoModeEnabled` is set.